On her first day with Claude Code, Sunita, a bioinformatics analyst, has browser tabs open on setup guides, an installation that seems slightly off, and no project instructions written.

She can ask Claude Code itself. It can explain its own use when given questions like "how do I set up hooks?" or "what's the best way to structure my CLAUDE.md?" CLAUDE.md is the file where you keep persistent instructions for Claude.

Two built-in commands handle the rest of her list:

```text
/init
/doctor
```

`/init` generates a starter CLAUDE.md for her project, so she doesn't begin from a blank file. `/doctor` runs a setup checkup that diagnoses installation and configuration issues and can fix them, which makes it the command to try for her odd installation.